Some delegated work suits the lead agent better than a narrow specialist, such as owning one independent code change. In Claude Managed Agents (beta), the lead can hand that piece to a copy of itself while keeping its specialists on the roster too. The entry that enables this is `{"type": "self"}`, added to `predefined_agents` under `subagents` next to the specialist IDs. This Python value goes to `client.beta.agents.create`, where `reviewer` is an existing agent:

```python
multiagent={"type": "multiagent_20261001",
            "subagents": {"type": "enabled",
                          "predefined_agents": [reviewer.id, {"type": "self"}],
                          "inline_agents": {"type": "disabled"}}}
```